Facing hundreds of undefined metrics, a lone data analyst at a bike-sharing startup considers letting a language model write all the definitions from raw tables and old queries.

Anthropic's data team tried that and reported in "How Anthropic enables self-service data analytics with Claude" (June 3, 2026) that it didn't work. The team had attempted to bootstrap its semantic layer, the compiled set of metric and dimension definitions, by having an LLM auto-generate definitions from raw tables and query logs. The results looked plausible but encoded the very ambiguities the team was trying to eliminate, and they were net-negative on its evals versus a smaller, human-curated layer.

The team's recommendation splits the work: generate the documentation with Claude, but have a human own the definition.